**Design note: matching Claude Code telemetry export to the backend**

Claude Code produces metrics and events as separate OpenTelemetry signals, each with its own exporter variable. Every layout below needs `CLAUDE_CODE_ENABLE_TELEMETRY=1`, and all variables are set before `claude` starts.

*One collector, one signal.* For metrics alone over OTLP gRPC, add `OTEL_METRICS_EXPORTER=otlp`, `OTEL_EXPORTER_OTLP_PROTOCOL=grpc` and `OTEL_EXPORTER_OTLP_ENDPOINT=http://localhost:4317`. For events and logs alone, `OTEL_LOGS_EXPORTER=otlp` takes the place of the metrics exporter setting.

*Separate backends.* When metrics and logs go to different systems, per-signal variables give each signal its own protocol and endpoint:

```bash
export CLAUDE_CODE_ENABLE_TELEMETRY=1
export OTEL_METRICS_EXPORTER=otlp
export OTEL_LOGS_EXPORTER=otlp
export OTEL_EXPORTER_OTLP_METRICS_PROTOCOL=http/protobuf
export OTEL_EXPORTER_OTLP_METRICS_ENDPOINT=http://metrics.example.com:4318/v1/metrics
export OTEL_EXPORTER_OTLP_LOGS_PROTOCOL=grpc
export OTEL_EXPORTER_OTLP_LOGS_ENDPOINT=http://logs.example.com:4317
```

*Prometheus scraping.* With `OTEL_METRICS_EXPORTER=prometheus`, metrics are scraped from `http://localhost:9464/metrics`. Self-hosted environments change the scrape target depending on runner capacity. The session binds port 9464 only at the runner's default capacity of one. At higher capacity, the runner re-exposes session counters and gauges on its own `/metrics` endpoint instead.

*Acceptance check.* For any layout that exports metrics, start a session and confirm that `claude_code.session.count` shows up in the backend. For the logs-only layout, submit a prompt and check for the `claude_code.user_prompt` event.